# Self-test: shortcuts added to Claude Code in March 2026

Each scenario below is solved by a change from Claude Code 2.1.71, 2.1.72, or 2.1.73.

## Scenarios

1. You are working over SSH and want to keep part of Claude's output without using the clipboard.
2. You interrupted Claude because your prompt contained a mistake. You want the prompt back and the conversation returned to the point before it.
3. You use voice input and would like an activation key other than the default, one that does not interfere with typing.
4. An internal tool should open a new Claude Code tab in VS Code and pass along a prompt.

## Answers

1. Open `/copy` and press `w`. Version 2.1.72 (March 10, 2026) added that key, which sends the focused selection straight to a file and skips the clipboard.
2. Press the Up arrow. In version 2.1.73 (March 11, 2026), Up after an interruption was improved to do both jobs together: restoring the interrupted prompt and rewinding the conversation.
3. Rebind `voice:pushToTalk` in `keybindings.json`. The keybinding arrived in version 2.1.71 (March 7, 2026) with space as its default. A modifier-plus-letter combination such as `meta+k` causes no typing interference.
4. Have the tool open the URI `vscode://anthropic.claude-code/open` with the `prompt` query parameter. Version 2.1.72 added this VS Code handler for opening a tab programmatically. Its `prompt` parameter is optional, as is its other parameter, `session`.